**Does vendor-check warn about contracts that are about to lapse? And what about ones already expired?**

Both cases are covered. The vendor-check skill in Anthropic's Legal Productivity Plugin tells Claude to highlight prominently any agreement that is approaching expiration, and it defines that as within 90 days. For agreements that have already expired, the instruction is to flag those that may still have surviving obligations, meaning duties that continue after the agreement ends. Confidentiality and indemnification are the examples the skill names. These flags are part of an agreement status report, and the skill says such reports should be verified against the original documents by qualified legal professionals.